Claude's feedback buttons get an explicit line in a nonprofit's AI use policy, according to Claude Academy's tutorial for organizations on Team and Enterprise plans. The paragraph on how Claude handles the organization's data should say whether feedback is on or off. The example wording is "The feedback buttons are [on/off]," and when they are on it continues with an instruction to staff: don't submit feedback on conversations that contain client or donor details.